**Q: None of our HubSpot leads are linked to companies. We never set that up. What does that do to the lead-triage scores, and is there a way around it?**

In the lead-triage skill from Anthropic's small-business plugin, when no lead in a HubSpot portal has a company association, company fit scores 5 across the board, so that dimension contributes nothing to the ranking.

The way around it is a lead-data connector, either Apollo or Clay, which the skill treats as peers. With one connected, the skill can fill the gap by enriching from each lead's email domain, after asking your permission. It collects only leads with no associated company and a business email domain, and skips personal domains such as gmail, outlook, yahoo and icloud because there is nothing to enrich.